Priya maintains a typed HTTP client for her team's internal platform. She is modelling the call that removes an item from an agent session and must decide which headers to expose and what type each one gets.

For the Claude API's beta Delete Session Resource endpoint, `DELETE /v1/sessions/{session_id}/resources/{resource_id}`, three headers are defined, and all three are optional:

- `anthropic-version` is a string, for example `2026-10-21`.
- `anthropic-beta` is an array of AnthropicBeta values, for example `managed-agents-2026-04-01`.
- `anthropic-workspace-id` is a string.

Priya models two optional strings and one optional array. The array matters most for her types, because `anthropic-beta` is the only one of the three that is not a plain string. For Managed Agents calls on Claude Platform on AWS, her client sends the workspace ID in `anthropic-workspace-id`, as Anthropic's AWS curl example does.